**Q: My understanding is that Asana uses Claude behind its agents for the heavier jobs, like producing documents. Is that right?**

Yes. According to Anthropic's September 29, 2026 article on how Asana builds human-agent teams, Claude powers any agentic work at Asana that generates documents or runs complex tasks. The article gives three examples, drawn from different teams across the company. One is answering product questions that arrive in a Slack channel. Another is briefing executives on at-risk renewals. The third is planning engineering cycles with Command by Asana, a product for managing large engineering teams.